**A teammate says Claude Platform on AWS and Amazon Bedrock are both AWS, so one EFS setup procedure covers them. True?**

They use different procedures for Enterprise Frontier Safeguards (EFS), the beta feature that puts customers' safety data in a bucket held by you or the customer. Claude Platform on AWS follows the "Setup on other platforms" steps, which it shares with Claude Models on Google Cloud (Anthropic managed). Amazon Bedrock has its own guide, "Offer Enterprise Frontier Safeguards on Amazon Bedrock". Claude Models on Google Cloud (Google managed) also has separate steps, the Google Cloud setup steps for platforms. If you can offer EFS on a platform outside that list and outside Claude Platform itself, contact your cloud provider's account team.